**One metric, two readings: accepts and rejects in Claude Code telemetry**

Claude Code emits `claude_code.code_edit_tool.decision`, which records permission decisions for its code editing tools. The ROI guide in Anthropic's claude-code-monitoring-guide repository reads this metric in two ways in its pseudocode.

| | Accept side | Reject side |
|---|---|---|
| Business question | How does tenure correlate with effective usage? | Where are developers getting stuck? |
| Filter | `decision="accept"` | `decision="reject"` |
| Form of result | A rate | A threshold of more than 10 |
| Grouping | Developer | Developer and tool |
| Outside data | Developer tenure | None |

On the accept side, a developer's tool acceptance rate is accepted decisions divided by all decisions:

```
acceptanceRates = sum(claude_code.code_edit_tool.decision{decision="accept"}) by (developerId) / 
                 count(claude_code.code_edit_tool.decision) by (developerId)
```

The guide correlates those rates with three experience categories (junior, mid and senior) and follows their progression over a 90-day window grouped by experience level. That analysis assumes the organization already has developer tenure data in its analytics platform.

On the reject side, a "tool rejection hotspot" is any developer-and-tool pairing where `claude_code.code_edit_tool.decision{decision="reject"} > 10`. Hotspots are one of three problem patterns that the pseudocode detects. A second is the long unproductive session, defined as a duration over 30 minutes with `claude_code.commit.count == 0` and grouped by developer and session. The third is the API error pattern, which counts `claude_code.api_error` grouped by error and model.